**Fixing "Browser extension is not connected"**

"Browser extension is not connected" in Claude Code is resolved in a short sequence. Check that the Claude in Chrome extension is signed in to the same claude.ai account and organization as Claude Code. Restart Chrome and Claude Code. Then reconnect by running this at the Claude Code prompt:

```text
/chrome
```

If the error persists and the organization uses IP allowlisting, the allowlist may be rejecting the connection to `bridge.claudeusercontent.com`.